**Why an edited secret entry has no effect yet**

A new or corrected entry does nothing until Claude Code's self-hosted Agent Proxy restarts, because the proxy reads its entries only at start. For a proxy in Kubernetes, swap in a new ConfigMap, restart the Deployment with `kubectl rollout restart`, and let the rollout finish. For a proxy on a VM, install the new YAML file before restarting. Check right afterward that the proxy came up, since it won't start on YAML it can't parse. The file being updated here is the secrets file, which maps ids to value sources and allowed hosts.